A developer setting up Claude for her brother's bike shop wants to know, before he relies on it for social media designs, what usually goes wrong and where that is written down.

The place to look is `small-business/skills/canva-creator/reference/gotchas.md` in the anthropics/knowledge-work-plugins GitHub repository. The canva-creator skill is part of Anthropic's small-business plugin, and this reference file lists "common failure modes for the canva-creator skill." Its entries explain why a mistake matters and then show a bad example and a good one. Topics include making Canva designs for emails, generating without an API budget, skipping calendar approval, leaving image slots unfilled, and trusting a success status without looking at the design.

In Claude Code, the plugin installs with:

```bash
claude plugin marketplace add anthropics/knowledge-work-plugins
claude plugin install small-business@knowledge-work-plugins
```